A legal operations manager is trimming the budget for a patent case over a smart thermostat. Now that the team has a detailed element-by-element chart, she asks whether the line items for taking the device apart, reading its source code and hiring specialists can be cut.

The `/claim-chart` skill in Anthropic's claude-for-legal `litigation-legal` plugin does not offer itself as a replacement for that work. It states that it does not substitute for expert analysis. Source code review, teardowns, technical experts and damages experts are, in its words, "separate work products this chart routes to, not replaces."

The chart shows where evidence is still missing. In patent mode the needs-evidence list is the priority output, and the spreadsheet's `_gaps` sheet lists every `gap`, `needs-evidence` or `needs-discovery` row with what is still needed.